**Isn't a cease-and-desist drafted with the claude-for-legal ip-legal plugin only going to say "stop"?**

Stopping is just one option. Step 4 of send mode in the ip-legal cease-desist skill asks what the client actually wants and offers seven remedies. Stop means ceasing the infringing use. Account means reporting sales, profits and volumes as a damages baseline. Destroy covers destroying or recalling infringing inventory, and damages means a monetary settlement. Transfer or assign covers handing over a domain or account, or assigning the accused mark or copyright. Public correction means taking down offending content or making a public statement. Confirm in writing is a compliance undertaking by a date. The skill says to pick the actual remedies.